Picture a developer who points her cursor at a method in her code editor and reads, "Cancels the batch if it is pending." She can't tell which batch is meant or what "it" refers to, and the popup shows nothing more.

The contributor rules in the CLAUDE.md of anthropics/anthropic-sdk-rust address this kind of confusion. Each public item's docs must stand alone, because an editor's hover shows nothing else. For the Anthropic SDK for Rust, docs should:

- name or link a product term on first use, writing "message batch" rather than "the batch";
- repeat a noun where a pronoun could mean two things;
- give each case its own sentence;
- list three or more conditions as bullets;
- say what follows from a rule, meaning what fails and what to do instead.